**Adding a built-in tool inline partway through a conversation**

Offering bash, code execution or the browser toolset from some point in a conversation onward can be done with an inline definition in the beta Claude Messages API, under the `inline-tools-2026-09-15` beta. The same object that a `tools` entry holds, a `BetaToolUnion`, is placed in the `definition` field of a `tool_definition` object, and that object becomes the `tool` of a `tool_addition` block. A compaction block, which summarizes previous context, may carry these entries in `tool_changes` for the client to return unchanged.

```json
{
  "type": "tool_addition",
  "tool": {
    "type": "tool_definition",
    "definition": {"type": "browser_toolset_20260801"}
  }
}
```